An object like this one describes a session that ran on a Claude Enterprise user's machine:

```json
{
  "type": "compliance_local_session",
  "id": "clls_01HyLqMnOpQrStUvWxYzAbCd",
  "organization_uuid": "9a1e0000-0000-0000-0000-000000000000",
  "workspace_id": null,
  "user": {"id": "user_01HqRsTuVwXyZaBcDeFgHiJk", "email_address": null},
  "product_surface": "claude_code",
  "created_at": "2026-07-08T09:15:43Z",
  "updated_at": "2026-07-08T09:52:10Z",
  "tags": {}
}
```

Such objects fill the `data` array, next to a `next_page` token. To get those created since a given date, send your Compliance Access Key with cURL:

```bash
curl -G "https://api.anthropic.com/v1/compliance/apps/sessions/local" \
  -H "x-api-key: $ANTHROPIC_COMPLIANCE_ACCESS_KEY" \
  -H "anthropic-version: 2026-10-21" \
  --data-urlencode "created_at.gte=2026-07-01T00:00:00Z" \
  --data-urlencode "limit=100"
```

That call targets the Compliance API local session list endpoint.